**One fallback state for the whole server?**

*My Go chat backend handles many users at once with Claude Fable 5.2 and the client-side refusal fallback middleware. I was going to create a single global state object at startup. Good plan?*

Scope it more narrowly. The middleware in the Claude Go SDK's `lib/betafallback` keeps its state per conversation, so each conversation gets its own `BetaFallbackState`, supplied like this:

```go
betafallback.WithBetaFallbackState(&betafallback.BetaFallbackState{})
```

The middleware itself is registered separately, with `option.WithMiddleware(betafallback.BetaRefusalFallbackMiddleware(...))`. If the client also takes a `bedrock.With...` or `vertex.With...` option, give the middleware to `anthropic.NewClient` ahead of that option, since it silently does nothing after it or on a single call. This client-side route is for platforms other than the Claude API and Claude Models on Google Cloud (Anthropic managed).